Protected health information is a kind of content that a platform must keep away from certain Claude Platform workspaces at all times. The workspaces in question are those that have Enterprise Frontier Safeguards (EFS) switched on. When a platform begins sending an onboarded customer's requests to an EFS workspace, none of those requests may contain protected health information.